A garden-planning app already has the Claude API drop old plant-database lookups. In a pull request, a teammate adds the removal of Claude's earlier reasoning too, appending the new entry to the end of the existing list. The reviewer asks whether position makes any difference.

It does. Both behaviors are strategies of context editing, a beta feature enabled with the header `context-management-2025-06-27`, and they are listed in the `edits` array of `context_management`. Whenever a request uses multiple strategies, thinking block clearing (`clear_thinking_20251015`) must be listed first. Tool result clearing (`clear_tool_uses_20250919`) goes after it, so the new entry moves to the front:

```python
context_management={
    "edits": [
        {
            "type": "clear_thinking_20251015",
            "keep": {"type": "thinking_turns", "value": 3},
        },
        {"type": "clear_tool_uses_20250919"},
    ]
}
```

Each strategy is still configured independently in its own object, and only the order is fixed.